**Q: So Ask Aya is purely a one-on-one advice tool for individual workers, correct?**

That covers only half of how the National Domestic Workers Alliance (NDWA) describes its direction. Ask Aya, which NDWA built on Claude, does help a nanny, cleaner, or home care worker through a hard workplace moment. Alistair Stephenson, NDWA's Chief Strategy and Impact Officer, also gave it a second purpose when speaking with Anthropic: "The future of Ask Aya is both individual and collective: helping one worker in one hard moment, and helping the workforce as a whole build more power."